**Q: I've made artifacts in chat, in Code and in Cowork, and I keep losing track of which is where. Is there one place in Claude Desktop that shows them all?**

There is. Claude Desktop v1.13576.0 (2026-06-16) added a unified Artifacts view that lists chat, Code, and Cowork artifacts in one searchable place. It includes a "New artifact" menu and a "Filter by" control that narrows the list by source.

The release also updated the artifact panel inside Code sessions. From the title dropdown you can switch between the artifacts that the session has published. The panel shows when an artifact was last updated and lets you copy a share link, while the overflow menu has actions to open, share, or delete the artifact.